`callAgent<T>(options)` is the `ListenerContext` method that spawns a Claude subagent from a TypeScript listener in the email-agent demo of anthropics/claude-agent-sdk-demos. Its options hold a `prompt` string, a `schema` of type JSONSchema and an optional `model`, and it returns `Promise<T>`:

```typescript
callAgent<T>(options: {
  prompt: string
  schema: JSONSchema
  model?: "opus" | "sonnet" | "haiku"
}): Promise<T>
```

The demo's finance example comments its use of this method as applying "when callAgent is implemented".